**Do subagents inherit the coordinator's model and tools?**

*Multiagent session in Claude Managed Agents: same model, prompt and tools for everyone?*

Not automatically. In a Claude Managed Agents (beta) multiagent session, where a coordinator agent delegates to subagents, each agent runs in its own thread. A thread is a context-isolated event stream that has a conversation history of its own. The model, system prompt, tools, MCP servers and skills used in a thread come from the config of the agent running there.

That lets you run a worker on a different model from the coordinator, with a narrower system prompt and fewer tools. A roster entry of `{"type": "self"}` is a copy of the coordinator, so it has the same model, system prompt and tools, without the ability to delegate further.